Suppose Acme uses a developer's product and wants to pay for its Claude API usage there through its own Claude organization. Both sides have a part to play. The developer adds a record representing Acme to the developer's own organization; this record is called a user profile. A person at Acme clicks "Link your Claude organization" in the product and gives approval for the app on Claude's approval page. These steps link a customer for Linked billing, a beta feature of Claude Platform OAuth.